**Anthropic C# SDK 12.52.0: Organization API and Admin API**

Version 12.52.0 (2026-09-30) of the Anthropic C# SDK made the Organization API endpoints generally available (GA). It also expanded the Admin API with these areas:

- Claude Enterprise analytics, spend limits, and RBAC (role-based access control) groups and roles
- per-user usage and cost reports, as part of Admin API analytics
- Plugins and Plugin Marketplaces